**Q: I've used plenty of embed SDKs, so I assume I can call Zoom Virtual Agent APIs as soon as I've initialized the SDK. Correct?**

No. According to the `build-zoom-virtual-agent` skill in the partner-built Zoom plugin for Claude (GitHub repository anthropics/knowledge-work-plugins), initialization and readiness are separate steps. After initializing the SDK in a web or WebView container, an integration should wait for readiness before calling APIs. The skill names two ways to wait: the `zoomCampaignSdk:ready` event or `waitForReady()`. They are given as alternatives. Waiting is the third step in the skill's six-step lifecycle pattern, coming after SDK initialization and before bridge handlers are registered.